Sending new results is safe and changing earlier content is risky when a Claude API agent uses async tools, whose slow calls get an immediate `status: "running"` answer and a late result afterwards. Both kinds of result go through without trouble. Introducing or altering the wait tool entry may not, and the same goes for rewriting a result that precedes a response containing a thinking block. What these changes can fail is the preserved-thinking prefix check, with consequences that differ by model.